Accounts-payable paperwork reaches a small business through several channels, and the quality of the data differs from one to the next. Six such channels, ordered by how cleanly their data arrives, are a mail label or folder for payables in Gmail or Microsoft 365 (or a `bills@` alias), notification emails from vendor portals, uploaded PDFs, photos of paper taken on a phone, feeds from Ramp or Expensify, and statements from vendors. That ranking appears in the intake and extraction reference of ap-processor, a skill in the Small Business plugin that Anthropic publishes in anthropics/knowledge-work-plugins on GitHub.